**The Pareto frontier chart in "Cost Optimization on the Claude API"**

The Pareto frontier chart in the Claude Cookbook notebook "Cost Optimization on the Claude API" (published August 9, 2026) places every tested configuration on two axes: dollars per 10k tasks, on a log scale, and mean pass count across that configuration's trials. A blue staircase marks the frontier, meaning the best pass rate available at or below a given cost. The shaded area under the staircase is labeled the "dominated region." Each configuration that lands there costs more than some point on the frontier and scores no higher.